**Section 1.2 Schema in FDA-Clinical-Protocol-Template.md**

`FDA-Clinical-Protocol-Template.md` is an asset of the clinical-trial-protocol skill in Anthropic's GitHub repository anthropics/healthcare. It is a suggested format for Phase 2 and 3 trials funded by the National Institutes of Health (NIH) and run under a Food and Drug Administration (FDA) Investigational New Drug (IND) or Investigational Device Exemption (IDE) application. Its Section 1.2, titled Schema, should contain a diagram that gives a quick "snapshot" of the study. The template says this diagram should ideally be limited to 1 page.